Expecting the first chunk of a 10 MiB tool response to get through would be a mistake on a self-hosted Claude Managed Agents server. None of that result reaches the model, which is handed an error instead. The response came from a Model Context Protocol (MCP) server, the kind of service that gives agents their external tools, and it crossed the 8 MiB line. Past that size, responses are refused rather than shortened.